**Combining experimental features in one Claude API request**

When a single HTTP request to the Claude API needs three betas, either of two layouts works. One layout gives each beta its own header line, and none is lost, since the Claude API reads all of them:

```http
anthropic-beta: feature1
anthropic-beta: feature2
anthropic-beta: feature3
```

The other joins the names with commas in one line, which has the same effect: `anthropic-beta: feature1,feature2,feature3`.